**Matching the number of approvers to the risk of a change**

Billing code and test fixtures can have different approval requirements in the same GitHub repository. A team might ask two people to approve billing changes, while a test fixture change needs one person after Code Review, Claude Ship's pull request reviewing agent, has passed. Raising the count on risky changes and lowering it on routine ones is the job of Claude Approvals, a policy-driven pull request check that is in public beta on Team and Enterprise plans.